**Deciding whether users may remove an automatically installed plugin**

Once an administrator has decided that a plugin in the system-wide `org-plugins/` folder of Claude Desktop on 3P should install on its own, one question remains: may users get rid of it? If yes, and their removal should last, the manifest `.claude-plugin/plugin.json` should set `installationPreference` to `"auto_install"`. If no, the value is `"required"`, which hides **Uninstall** and restores any removed copy at the next sync, meaning the next launch or session start.

```json
"installationPreference": "auto_install"
```

```json
"installationPreference": "required"
```